**Running inference on US servers across Claude apps**

To have every Claude app run inference on US servers, a Claude Enterprise organization uses a single setting. That setting governs the location of inference, and some things fall outside it: the place where data is stored, the place where connectors process data, and the Claude API are not governed by it. Anthropic calls the setting US-only inference.